**How do I list the files that belong to one Managed Agents session with the TypeScript SDK?**

Call `client.beta.files.list` with two parameters. `scope_id` holds the ID of the Claude Managed Agents session, and `betas` holds the beta identifier `managed-agents-2026-04-01`. The file entries come back in the result's `data` array, which you can loop over.

```typescript
const files = await client.beta.files.list({
  scope_id: session.id,
  betas: ["managed-agents-2026-04-01"],
});

for (const f of files.data) {
  console.log(f.id, f.filename, f.downloadable);
}
```

In this snippet, `client` is an `Anthropic` instance from `@anthropic-ai/sdk` and `session` is the object returned by `client.beta.sessions.create`. Use this call to find what the agent wrote to `/mnt/session/outputs/`; note that the files you mounted as inputs are listed too.